**I'm rebuilding a leaf from an `anthropic_access` event and included every field the feed returned, `transparency_log_leaf_index` too. Is that right?**

Leave that field out. In the Access Transparency transparency log (beta), `transparency_log_leaf_index` is assigned when the event is appended to the log, and it is not one of the fields that make up the leaf. A leaf entry is one schema-version byte followed by canonical JSON (RFC 8785) of that version's fixed set of fields. Fields the Compliance API Activity Feed serves outside that set, such as `workspace_uuid` and `transparency_log_leaf_index` itself, are ignored. The index gives the event's position, which you pass as `leaf_index` when requesting an inclusion proof.